# Code Review: A Before-and-After Formatter for Claude Compliance API Activities

This plain Python function, which uses no SDK, takes one decoded item from the `data` array of `GET /v1/compliance/activities` and describes the setting that changed.

```python
def describe(a):
    t = a.get("type")
    if t == "org_sso_provisioning_mode_changed":
        return MODE_LABELS[a["new_mode"]]
    if t == "org_sso_scim_welcome_email_toggled":
        return (a["previous_enabled"], a["enabled"])
```

**Comment 1: the mode lookup can fail.** On `org_sso_provisioning_mode_changed`, `new_mode` and `previous_mode` are optional strings that may be null. Values like "LOGIN_ONLY", "JIT_PERMISSIVE", "JIT_ADVANCED", "SCIM_PERMISSIVE" and "SCIM_ADVANCED" are examples of a string field, so the `MODE_LABELS` dictionary should not be assumed complete. The draft also drops the single sign-on (SSO) provisioning mode that applied before the change.

**Comment 2: only one of the two booleans is required.** For `org_sso_scim_welcome_email_toggled`, which records toggling of the SCIM-provisioned welcome email, `enabled` is the required state after the change. `previous_enabled`, the earlier state, is optional and nullable.

**Comment 3: one branch can serve a second toggle.** `org_sso_seat_tier_assignment_toggled` reports SSO seat tier assignment with the same pair: `enabled` afterward, and an optional, nullable `previous_enabled` beforehand.

**Comment 4: another pair is unhandled.** `org_office_agents_otlp_settings_updated`, which covers the Office agents OpenTelemetry monitoring export settings, has the optional, nullable strings `previous_otlp_protocol` and `new_otlp_protocol`.

The revised version returns a `(before, after)` tuple:

```python
def describe(a):
    t = a.get("type")
    if t == "org_sso_provisioning_mode_changed":
        return (a.get("previous_mode"), a.get("new_mode"))
    if t in ("org_sso_scim_welcome_email_toggled",
             "org_sso_seat_tier_assignment_toggled"):
        return (a.get("previous_enabled"), a["enabled"])
    if t == "org_office_agents_otlp_settings_updated":
        return (a.get("previous_otlp_protocol"), a.get("new_otlp_protocol"))
```